**CI still tests on 3.9. Is that a problem for the new Anthropic Python library?**

*I assumed `anthropic` 1.x runs wherever 0.x did.*

That assumption no longer holds: the `anthropic` Python SDK 1.x requires Python 3.10 or newer. On 3.9, `pip` keeps resolving the last 0.x release, so nothing breaks until you move.

To find a leftover 3.9 floor, search for `requires-python`, `python_requires`, `python-version`, `py39` and `3.9`. Look through dependency manifests, CI config, `tox.ini`, `noxfile.py`, `.python-version` and any `Dockerfile`, where a `python:3.9` base image counts too.

Raising the floor is a decision for the project's owners. Propose the floor bump and the CI-matrix change as their own edit instead of folding them silently into the SDK upgrade.